"How does an agent know what good work looks like?" a creative director asks before letting her junior staff rely on one. In Runway Agent, the answer is skills. Runway's in-house Technical Artists write them from years of working with media models, and each skill captures their best practices and quality bar for a specific type of output. That tells Claude, the agent's reasoning layer, what great work looks like and how to get there. Every skill is tested against the artists' standards before it ships. When an artist improves a skill, every session that uses it improves too. Anthropic's case study on Runway says expertise that once sat with a few operators now reaches every user.